Three analysts have been working with Claude in a small group conversation in Slack rather than a named channel. This week Claude stopped answering them, just after their administrator confined it to a pilot channel. They ask for their conversation to be added to the pilot.

In Claude Tag, the **Enable Claude Tag** switch covers group DMs. While the switch that covers a workspace is off, Claude doesn't answer in that workspace's group DMs, and a group DM can't serve as a chosen channel.

The analysts can move their work to a channel. They invite Claude there, and an Owner or a Claude Tag admin turns on **Enable Claude Tag in this channel** on that channel's page. One-to-one DMs from members with a connected Claude account differ: the per-scope switches for channels and workspaces don't cover them.